**Who flips the switch for Enterprise Frontier Safeguards on a Google Cloud project: us, Anthropic or Google?**

*We serve Claude to our own customers from Google Cloud. I assumed I'd open a ticket with Google first.*

Anthropic's side comes first, and you don't contact Google yourself. For Enterprise Frontier Safeguards (EFS, in beta; Google calls it Preview) on Claude Models on Google Cloud (Google managed), start once your storage is active. In the Verification Portal, open **Enterprise Frontier Safeguards** under **Programs**, find **Google Cloud projects**, and turn on the project that calls Claude. A project that is missing from that list is a question for your account team. After that, ask your Anthropic account team to have Google enroll the project in EFS.